**Q: I've just run the fraud-detection skill from Anthropic's healthcare plugin on a claims dump. Is there any way to look for billing patterns that its built-in detectors don't catch?**

Yes. The fraud-detection skill in the healthcare plugin of Anthropic's anthropics/healthcare GitHub repository has a step for that, called "propose new detectors" and described in `PROPOSE-DETECTORS.md`. It is run after a sweep, meaning after the skill has already run its detectors over the claims. The skill ships with 22 deterministic detectors, numbered D1 to D22, and the proposal step mines the data for patterns those 22 don't cover. The file's title describes its purpose as "close the loop": a completed sweep becomes the starting point for suggesting new coverage.